During a test of two vendors, a job-interview practice app lets a non-Claude model answer one turn in a session otherwise run by Claude Opus 5.6. The developer worries that mixing in a foreign reply means throwing away everything Claude reasoned earlier and starting a separate history.

One shared history works. Claude Opus 5.6 has preserved thinking, under which each thinking block (earlier reasoning that the code sends back) is tied to the `system`, `tools`, and messages that came before it. Adding to a conversation changes none of that. A turn from another provider's model goes at the end of the conversation, expressed as `text` and `tool_use` content, and Claude's earlier thinking stays valid.

Slotting the turn in earlier, or overwriting an existing message with it, would change what precedes later thinking blocks. Those blocks would fail the prefix check, and the request could get a 400 error.